The Claude Academy connector reads only public learning content from academy.claude.com, Anthropic's free learning site for Claude. It is anonymous and doesn't know who the user is. Personal progress and completion badges therefore don't appear when Claude searches or reads Academy material in a conversation. To see progress and badges, sign in at academy.claude.com.